**I remember a claim that tl;dv's revenue went up 500% after it added Claude. Is that the right number?**

Yes, 500% is the revenue increase reported in Anthropic's Claude customer case study on tl;dv, the meeting intelligence platform. The study gives it alongside two other business results of integrating Claude: 300% growth in new customer sign-ups and a 20-30% decrease in monthly customer churn. Its explanation is that these figures reflect the greater value users were getting from the tl;dv platform once Claude was part of it.